A clinical supervisor at a payer asks what happens when the AI reviewer reads a request and can't tell whether it qualifies. She is concerned that it might guess in one direction or the other.

The Prior Authorization Review Skill in Anthropic's anthropics/healthcare repository has a rule for this in its `references/rubric.md` file. When a case is unclear or uncertain, the recommendation is PENDING, which the decision table describes as the "Default safe choice when can't determine." The step-by-step instructions repeat it at the medical necessity stage: if unclear, PENDING as the safe default. This matches the skill's default Lenient Mode, which approves only when a request is clearly supported and requests additional information instead of denying. The PENDING result reaches her team as a draft recommendation that they may accept, reject or override with documented justification.